Every member of a running club gets the same coaching manual from a training app built on the Claude API, but the Python code personalizes the top of it:

```python
system = f"Runner ID: {user_id}\n{coaching_manual}"
if marathon_mode:
    system += marathon_notes
if beginner:
    system += beginner_notes
```

The developer expected all runners to share one cached manual. Prompt caching matches the exact prefix, so an interpolated user or session ID gives each user a separate prefix with no cross-user sharing. The conditional sections split things further, because every combination of flags is a distinct prefix.

The system prompt should stay frozen and hold only the manual. The runner's ID and the mode notes belong later, in `messages`: as a `{"role": "system", ...}` message where mid-conversation system messages are supported, or otherwise as text in a user message.